**How to add preserved-thinking telemetry to a Python service**

This procedure suits a service that calls the Claude API on a model with preserved thinking, such as Claude Fable 5.2 or Claude Haiku 5.5. When a replayed `thinking` block no longer matches the conversation that produced it, `drop_block` mode removes it and reports an `input_transformations` entry containing a `path`.

**1. Keep the request body as sent.** Each entry's `path` has to be resolved against that body to reach the actual block.

**2. Derive an identity from the block.** A `thinking` block is keyed by `signature`, a `redacted_thinking` block by `data`:

```python
def block_key(block):
    if block["type"] == "redacted_thinking":
        return block["data"]
    return block["signature"]

def record_drop(seen, block):
    key = block_key(block)
    is_new = key not in seen
    seen.add(key)
    return is_new
```

Use one `seen` set per conversation.

**3. Store the path, but never deduplicate on it.** Truncating or compacting history renumbers messages, and an already counted block would be counted again at its new index. The replay script `drop_block_probe.py` treats the path the same way, as a recorded detail beside a block-based key.

**4. Log a digest per request.** Hash the canonical `system`, the name-keyed `tools`, and `messages` up to each replayed thinking block. When a conversation breaks, take its first-break turn (`first_break_turn` in the probe's summary) and compare it with the harness code. The request where the digest changed directly follows the edit.

**5. Compute the baseline on a test slice.** Divide the conversations that have a first break by all conversations in the slice. That share is the figure later fixes are measured against.